`allowModsToOverrideDenyRules` is the setting a Claude Code administrator uses to let a user's mod approve some tool calls that a `deny` permission rule refuses. A mod is a plugin that runs code inside Claude Code. Without this setting, `deny` rules take precedence over a user's mod for the calls Claude makes, wherever the built-in guard loads. The guard is a policy mod named `sec-default@builtin` that Claude Code loads ahead of every mod a user installs.